**Claude Cowork: installation**

Claude Cowork is installed in three steps. The user installs the Claude desktop app, signs in, and then switches into Claude Cowork mode from the desktop app. One condition applies at sign-in: on a Team or Enterprise plan, an admin may need to enable Claude Cowork for the organization. Anthropic's product guide points these users to the Claude Cowork IT admin guide.